Organizations with managed `allowedMcpServers` and `deniedMcpServers` lists can choose which parts of the Claude desktop app enforce them on MCP servers that users add to the app. On Claude Desktop v6.28899.2 or later, one managed-only string key controls this. With no value set, the app behaves as if the value were `"code"`, checking both lists in local Code tab sessions. That key is `desktopMcpServersListScope`.